Splitting private equity returns by driver takes three calculations. The growth share is exit EBITDA minus entry EBITDA, times the exit multiple, divided by equity. The share owed to the multiple is exit multiple minus entry multiple, times entry EBITDA, divided by equity. The leverage share is the debt paid down over the hold period, divided by equity. These are the returns attribution formulas given in the returns-analysis skill of Anthropic's anthropics/financial-services repository.